A small analytics team wants Claude Enterprise to query its internal metrics MCP server and would rather not create certificates by hand. The proxy in their Docker Compose MCP tunnel stack still needs a server certificate from a certificate authority (CA) that the tunnel trusts.

The setup token option handles this. With a token from an Owner, the stack's setup component creates both and adds the CA through the tunnel certificate API, which is in beta. From the deployment directory, the engineer runs this and pastes the token at the prompt:

```bash
(
  printf 'Setup token: '; read -rs API_TOKEN; echo
  export API_TOKEN
  docker compose run --rm -T -e API_TOKEN setup </dev/null
)
```

Setup writes its CA and the proxy's server certificate to `data/`. If a CA is already there, setup keeps it.